**Which actions in a Claude API agent should get an "are you sure?" step, and how do I make that step enforceable?**

Reversibility is a useful criterion. Actions that are hard to reverse, such as external API calls, sending messages and deleting data, can be gated behind user confirmation. Gating means that your harness, the code handling Claude's tool calls, holds the action until it is approved.

Actions that require gating are natural candidates for dedicated tools, each defined for a single action with typed arguments. A `send_email` tool is easy to gate, since the call tells the harness what is about to happen. Compare a request made through a bash tool:

```bash
bash -c "curl -X POST ..."
```

That command is not easy to gate, because the harness receives it as an opaque string shaped like every other shell command.